**`client.messages.batches.results` in Python**

`client.messages.batches.results` is the Python SDK method that streams the results of a Claude Message Batch. It takes the batch ID and reads the results file in memory-efficient chunks, so a `for` loop handles one result at a time. Each item has a `custom_id` that identifies the request and a `result.type` that a `match` statement can branch on.

```python
import anthropic

client = anthropic.Anthropic()

for result in client.messages.batches.results(
    "msgbatch_01HkcTjaV5uDC8jWR4ZsDV8d",
):
    match result.result.type:
        case "succeeded":
            print(f"Success! {result.custom_id}")
        case "errored":
            print(f"Error {result.custom_id}")
        case "expired":
            print(f"Request expired {result.custom_id}")
```